**Setup component: does it run under all three certificate options of the Claude Enterprise MCP tunnel Helm chart, or only some?**

Only two of them. The setup component is the part of the tunnel stack that can create the CA and the proxy's server certificate.

* **Setup token:** The install runs the setup component first. It can add the CA with an Owner's setup token through the tunnel certificate API, which is in beta.
* **Your own CA:** You create the CA and give it to the setup component.
* **Your own server certificate:** The deployment runs no setup component, and it has no renewal job either.

That last option puts renewal on you. Nothing in the deployment replaces the server certificate that you issued, so renew it yourself before it expires.